A fraud investigator receives scanned statements and PDF files with each application and wants one tool to check the files, the applicant, and the transactions together. Inscribe's AI Fraud Analyst, one of its Claude-powered AI Risk Agents, was described as recently launched in Anthropic's case study. CTO Conor Burke said: "Our AI Fraud Analyst can detect fraud in images and PDFs, verify applicant details through KYC and KYB checks, uncover risky transactions, and provide auditable risk reports – all in about 90 seconds." KYC and KYB are checks that verify applicant details. The capabilities and the timing are Burke's own description of the product.